**Briefing: Contact Data and Privacy in the Leadfeeder Connector for Claude**

*What the connector offers.* The Leadfeeder connector for Claude includes five enrichment tools. Two concern company enrichment: `create_company_enrichment_job` and `estimate_company_enrichment_job`. Two concern finding contact data: `create_find_contact_data_job` and `estimate_find_contact_data_job`. The fifth is `enrich_ip`.

*Where the contact data comes from.* Leadfeeder says that the business contact data it provides comes from its B2B (business-to-business) database, and that this database is built from publicly available sources.

*The stated legal basis.* Leadfeeder treats this contact information as personal data. It names its legitimate interests, under Art. 6(1)(f) GDPR, as the legal basis for the processing, and it describes those interests as "providing and marketing our services to our users and clients". This statement of the legal basis is Leadfeeder's own.

*What individuals can do.* A person has three options regarding Leadfeeder's processing of their data: requesting removal, objecting to processing, or opting out. Two channels are available for this, the site https://privacycockpit.leadfeeder.com/ and the address privacy@leadfeeder.com. Leadfeeder's Privacy Center, at https://www.leadfeeder.com/privacy/privacy-center/, holds more information.

*How users get access.* People who use the connector in Claude sign in with a Leadfeeder account of their own. Leadfeeder's listing in the Claude marketplace says that they stay in control of what the assistant can do.